Allowing or denying a permission request was something an agent-type hook's answer could never do in Claude Code. For that reason, release 2.1.280 stopped running that hook type at that point and began showing an error that directs users to two other types, command hooks and http hooks. The hooks affected by this change are the `PermissionRequest` hooks.